`memory` is an optional frontmatter field that gives a Claude Code subagent, a specialized assistant with its own context window, a persistent memory scope. It accepts one of three values: `user`, `project`, or `local`. Setting it enables cross-session learning for that subagent.

```yaml
---
name: code-reviewer
description: Reviews code for quality and best practices
memory: project
---
```